**How do I recognize Anthropic's web search tool in a hook rule?**

*My regex strips the trailing digits from `web_search_20250305`. A teammate prefers matching `toolset_name`. Who's right?*

Neither approach holds up. In an Inference hooks tool call frame (Claude Enterprise only), `tool_info.tool_type` is the versioned type of a tool that Anthropic defines. Compare the whole string, and don't extract a name or date from it:

```python
is_search = block["tool_info"].get("tool_type") == "web_search_20250305"
```

Every platform tool, meaning one the Claude API runs while serving the request, has `tool_type`, and so do some client tools.

Your teammate's field, `toolset_name`, appears only on some tools. It names the server or group of tools that the tool belongs to, and it isn't a stable identifier.